A runaway plan can exhaust your Claude API quota when orchestration mode is on, since this session-level switch makes subagent fan-out the default and fan-out multiplies token usage. Counting subagents only for each call to Workflow, the example's fan-out tool, leaves the session total untracked. A harness for real workloads typically keeps a running count of launches over the entire session and declines to go past a hard cap. This safeguard is called budget enforcement.